**Key Resilience Patterns (Zoom Meeting SDK for Linux)**

"Key Resilience Patterns" is a four-item list for bot developers in the Zoom plugin's guide "High-Level Scenarios for Meeting SDK Linux". The first item is to always check `CanXXX()` before calling `XXX()`, as with `CanStartRawRecording()` ahead of `StartRawRecording()`. The second is to have fallback authentication methods, in the order OBF → ZAK → password-only. The third is to detect capabilities instead of assuming them, and the fourth is to use error codes to adapt behavior.